**How Claude Code flags oversized startup instructions**

At 40,000 characters in a single file, Claude Code begins warning about instruction size when the context window is 200K. This applies to whatever loads as the session starts, whether a CLAUDE.md, a rules file, or an `@path` import. Keeping every file under that figure doesn't guarantee silence, as a combined limit on the total of the smaller files produces a warning too. Terminal users see the oversized-file warning in `/status`.